`agent-{agentId}.jsonl` is the file name pattern for subagent transcripts in Claude Code. Each transcript is stored in this directory:

```text
~/.claude/projects/{project}/{sessionId}/subagents/
```

Since the name of each file contains the agent ID, these files are one place to find an ID when you want to reference a subagent explicitly. You can also ask Claude for the agent ID.